The activate request for External Storage, the Admin API's customer-owned storage under Enterprise Frontier Safeguards (beta), can return errors that have no `error.details.error_code`. A 400 of that kind means Anthropic refused a detail of the bucket: AWS account ID, bucket name, or region for Amazon S3, and region, project number, or bucket name for Google Cloud Storage. Follow its `message`. A 503 of that kind means Anthropic couldn't run its check, and for Amazon S3 the attach request can return it too. Retry in a few minutes, and tell your Anthropic account team if it persists.